`AnthropicOkHttpClient.builder().backend(...)` in Anthropic's Java SDK accepts a `BedrockBackend`, and there are two ways to give that backend an Amazon Bedrock bearer token, a credential used instead of AWS credentials. `fromEnv()` reads `AWS_BEARER_TOKEN_BEDROCK`; `builder()` takes the token and region in code.

```java
// Option 1: token from AWS_BEARER_TOKEN_BEDROCK
AnthropicClient client = AnthropicOkHttpClient.builder()
    .backend(BedrockBackend.fromEnv())
    .build();

// Option 2: token in code
client = AnthropicOkHttpClient.builder()
    .backend(BedrockBackend.builder()
        .apiKey("your-bearer-token")
        .region(Region.US_WEST_2)
        .build())
    .build();
```